Self-hosted workers for Claude Managed Agents (beta) support twenty model IDs. The Fable IDs are `claude-fable-5-2`, `claude-fable-5-1` and `claude-fable-5`. The Mythos IDs are `claude-mythos-5-2`, `claude-mythos-5-1`, `claude-mythos-5` and `claude-mythos-preview`. The Opus IDs are `claude-opus-5-6`, `claude-opus-5-5`, `claude-opus-5`, `claude-opus-4-8`, `claude-opus-4-7`, `claude-opus-4-6` and `claude-opus-4-5-20251101`. The Sonnet IDs are `claude-sonnet-5-6`, `claude-sonnet-5-5`, `claude-sonnet-5` and `claude-sonnet-4-6`. The Haiku IDs are `claude-haiku-5-5` and `claude-haiku-4-5-20251001`.